# Troubleshooting Briefing: Zoom Mail Integrations

This briefing matches symptoms to the guidance in `zmail-sdk.md`, the Zoom Mail Integration reference in the zoom-apps-sdk skill of the partner-built Zoom plugin for Claude, found in Anthropic's knowledge-work-plugins repository.

**No "ZMail JS SDK" can be found.** The reference flags as important that such a standalone SDK does not exist. Server-side email work goes through the Zoom Mail REST API, and mail plugins inside the Zoom client are built with the Zoom Apps SDK.

**Zoom Mail is not available on the account.** Business and Enterprise accounts must enable Zoom Mail, while Pro accounts have it on by default. The account must be Zoom Workplace Pro, Standard Pro, Business or Enterprise, and the OAuth app needs mail scopes.

**A redeclaration error appears.** The Zoom Apps SDK sets `window.zoomSdk` as a global, so `let zoomSdk` collides with it. The reference's fix is `let sdk = window.zoomSdk;`.

**The configuration call throws.** The reference initializes a mail plugin with this call:

```javascript
const configResponse = await sdk.config({
  popout: true,
  capabilities: ['insertContentToMailActiveEditor'],
  version: '0.16'
});
```

Its example catches an error here and logs "Not running inside Zoom client:". Inside Zoom Mail, `configResponse.runningContext` reads "mailTab".

**The REST access token is more than an hour old.** A Server-to-Server OAuth `access_token` is valid for 1 hour. A token is obtained by POSTing to `https://zoom.us/oauth/token` with a Basic `Authorization` header of base64-encoded `clientId:clientSecret`, content type `application/x-www-form-urlencoded` and the body `grant_type=client_credentials`.